A contributor editing an automated job is choosing which Claude model it should run and is considering an older one she has used before. The step already passes `--permission-mode auto`, so she assumes the safety setting holds whichever model she picks. According to the CLAUDE.md file of the anthropics/claude-agent-sdk-python repository, it does not.

Auto permission mode is the setting under which a tool call that needs permission, and that the allowed tools do not cover, runs only if Claude Code's safety review passes it. CLAUDE.md says to use `claude-opus-4-6` or a newer model for these GitHub Actions steps. The reason it gives is that on an older model Claude Code falls back to its default permission mode. The flag would still be written in `claude_args`, but the step would not be in auto mode. She chooses `claude-opus-4-6` or something newer.